A hospital system's litigation manager needs everything in the case file that touches one department head, and she is unsure what to gather or how to arrange it. Step 2 of the deposition-prep workflow, in Anthropic's claude-for-legal litigation-legal plugin, has Claude pull the witness's documents from the eDiscovery platform, which the skill names as Everlaw, Relativity or DISCO, if connected. Four groups are collected: documents the witness authored, documents sent to or from the witness, documents that mention the witness by name, and calendar entries and meeting notes where the witness was present. Claude organizes the set by date and flags the "hot docs," the skill's term for the documents that matter most for the case theory. The later topics of the outline draw on these documents.